An error result can be posted for a tool call while the tool itself keeps running. This happens when a self-hosted Claude Managed Agents session (beta) is stopped on a Python SDK worker and an uncancelable tool outlasts the wait, which is capped at 150 seconds across all such calls combined. The tools affected are synchronous custom tools, the kind declared with `@beta_tool`.